**What goes in `tools` if I only want the tools Claude Managed Agents ships with? Do I list each one?**

A single entry covers it: `{"type": "agent_toolset_20260401"}`. With the Python SDK, pass it to `client.beta.agents.create()` along with a `name` and a `model`:

```python
agent = client.beta.agents.create(
    name="Task Runner",
    model="claude-opus-5-6",
    tools=[{"type": "agent_toolset_20260401"}],
)
```

The method sits under `client.beta`, and Claude Managed Agents is a beta feature. Built-in tools run automatically inside the session sandbox, which handles bash, file operations and code execution, so your client has nothing to dispatch for them. The returned object carries `agent.id` and `agent.version`, which you use when creating a session.